**The host list seems to do nothing on older installs**

Ravi manages devices for a retail chain's engineering group. He deployed a list of network hosts for coding sessions under the key `allowedEgressHosts`, but machines that haven't updated the app in a while act as if he had never sent it.

The key name is the likely reason. `allowedEgressHosts` lists the hosts that the network sandbox in Claude Desktop Code sessions is restricted to, and it has an earlier name, `coworkEgressAllowedHosts`. An earlier version of Claude Desktop ignores the newer name.

On a Claude apps gateway, and before Claude Desktop 19.28495.0, administrators should use `coworkEgressAllowedHosts`. Ravi checks the app version on the affected machines, finds it below 19.28495.0, and deploys his host list to them under the earlier name. The limit on shell commands still needs a running sandbox on each device.